After tidying up unused resources, the developer of a bike-share rebalancing tool notices that the hourly planning job on Claude Managed Agents has gone quiet, though nobody asked to stop it.

A scheduled deployment pauses itself when one of its scheduled runs fails with a non-recoverable error: an archived subagent, or an environment that is archived or missing. A cleanup that archives the job's environment is enough. Recoverable failures, rate limits included, do not cause an automatic pause.

Subscribing a webhook endpoint to `deployment.paused` surfaces the stop. The same event fires when someone requests a pause, so the handler should not assume a fault. Compare it with the team's own pause requests, and for a failed scheduled run fetch the deployment run named in `deployment_run.failed` to read `error.type` and `error.message`. Once the deployment is unpaused and the schedule resumes, `deployment.unpaused` fires.